**How Claude refreshes its saved OAuth metadata copy**

Claude's saved copy of OAuth metadata for a Claude Enterprise MCP tunnel connector can't be cleared, so a change applies only when Claude rereads the metadata at a sign-in. The issuer and endpoints in a Tunnel OAuth configuration aren't affected by the copy. With that method or split metadata, the MCP server's and authorization server's metadata are saved together. If both reads succeed, a sign-in rereads both once the copy is more than 5 minutes old. If either fails, Claude can keep the copy for up to 24 hours, so a correction, such as to `resource`, has to wait.